A reviewer reading a teammate's script for the Claude API might find the output of `ant auth print-credentials --access-token` placed in the header meant for API keys. That is an error. The command prints the access token of an `ant` CLI login made with `ant auth login`, and such a token is not an API key. The fix is to prefix the token with `Bearer`, send it in the `Authorization` header, and remove it from `x-api-key`, which is only for API keys.

```bash
-H "Authorization: Bearer $(ant auth print-credentials --access-token)"
```